Before his team adopts a new developer tool, an engineering lead likes to know which model is behind it. His developers already track their work in Atlassian products and have asked about Atlassian's own AI tool for programmers.

That tool is Rovo CLI. Anthropic's Atlassian case study describes Rovo CLI as Atlassian's primary developer AI experience and says that Claude powers it. This fits the pattern the case study gives for Atlassian's model choices: the company put Claude behind workloads where a wrong answer costs the most, because Claude stood out for consistent instruction-following, strong long-context handling and dependable tool orchestration. Rovo CLI sits alongside other Atlassian products that Claude helps power, including Rovo Chat and the early-access Rovo Max.